A user who cannot click the install button on Claude's Google Workspace Marketplace listing because it is greyed out should go to their Google Workspace admin. Only that admin can lift the block, by allowing the app or by installing it for the organization. The restriction originates with Google, which may word it as "This application is not allowed by your administrator." Until the admin acts, Claude for Google Workspace, the beta sidebar for Docs, Sheets, and Slides, cannot be installed.